Extra properties one level down in a Claude API request are set on the builder of the nested class itself. The Anthropic Java SDK supports this for nested headers, query parameters and body classes, with `Metadata` on a Messages request as an example:

```java
MessageCreateParams.builder()
    .metadata(
        Metadata.builder()
            .putAdditionalProperty("secretProperty", JsonValue.from("42"))
            .build()
    )
```

Values should be limited to trusted input data, the same security rule that covers every `putAdditional` method. Writing happens through `putAdditionalProperty()` on the nested builder, and the nested built object returns what was written through `_additionalProperties()`.